A school department head tries to link her school email to Claude and gets an error saying that an administrator must grant app permissions. Retyping her password changes nothing.

The error appears when someone connects a work or school account to Claude's Microsoft 365 connector before admin setup is finished. Such accounts are tied to a Microsoft Entra tenant, and every tenant needs a one-time consent from a Microsoft Entra Global Administrator. She should ask that person to complete consent.

On a Team or Enterprise plan there is a second requirement: the Claude organization owner also needs to enable Microsoft 365 in organization settings. With setup complete, she finds Microsoft 365 in the list of connectors, clicks "Add," chooses "Work or school account" if asked, and signs in with that account.